`onOneWayAudioRawDataReceived` is a Zoom Meeting SDK audio callback that delivers per-user audio, as described by the Linux transcription bot guide in the Zoom plugin (anthropics/knowledge-work-plugins). It takes an `AudioRawData*` and a `uint32_t node_id`, and `node_id` identifies the speaker. The guide marks it as optional and intended for speaker diarization, meaning attributing speech to individual speakers. In the example class its body holds only comments.

```cpp
void onOneWayAudioRawDataReceived(AudioRawData* data, uint32_t node_id) override {
    // Per-user audio (optional - for speaker diarization)
    // node_id identifies the speaker
}
```